**Q: Top-level fields in a litigation-legal `_log.yaml` row?**

The `/matter-intake` skill in the litigation-legal plugin (Anthropic's claude-for-legal repository) adds one row per new matter to the `_log.yaml` matter log. Its example row, filled with sample data, has these top-level fields in order: `id`, `name`, `type`, `role`, `counterparty`, `jurisdiction`, `status`, `stage`, `source`, `outside_counsel`, `conflicts`, `risk`, `materiality`, `exposure_range`, `internal_owners`, `legal_hold`, `related_matters`, `opened`, `next_deadline`, `last_updated` and `path`.

The `id` is the matter slug, a lowercase, hyphenated name with the year at the end. The `path` points to the matter's folder, `matters/[slug]/`. In the sample row, those two fields read:

```yaml
- id: acme-v-us-2026
  path: matters/acme-v-us-2026/
```